Microsoft Foundry (hosted on Azure) lists fewer models for the browser use tool than the Claude API does. Its list contains no Claude Fable model and no Claude Mythos model, and it also leaves out Claude Opus 5.6. The tool, which lets Claude act on webpages in a browser your application runs, is available there through the Messages API with Claude Opus 5.5, 5, and 4.8, Claude Sonnet 5.6, 5.5, and 5, and Claude Haiku 5.5.